**Per-skill limit in Skills over MCP**

The per-skill limit applies to every skill that an MCP server serves to Claude through the MCP Skills extension. A skill may contain up to 512 files and up to 16 MiB. Its files are the ones named in the `resources` array of the skill's `skills/list` entry, which lists each file in the skill's folder once, `SKILL.md` included. Skills that Anthropic scans have further limits on fetch time, file types and paths.